Leaving `citations` out of a Claude API `search_result` block (developer content Claude can cite) turns citations off for it, since they are disabled by default. The field is an object holding one boolean, `enabled`, and it has to be set on purpose:

```json
"citations": {"enabled": true}
```

Every search result in a single request must use the same setting, so a request cannot combine some results with citations on and others with citations off.